**I listed Claude Opus 5.5 as a fallback for a Claude Opus 5.6 thread, yet I got a plain refusal with no error. I assumed every listed fallback gets tried?**

Not on a message thread. When the Claude API can't rebuild a thread's conversation for a given fallback model, it skips that model and reports no error. Claude Opus 5.5 might be skipped on a Claude Opus 5.6 thread, and Claude Sonnet 5.5 might be skipped on a Claude Sonnet 5.6 thread. If your requested model refuses and no fallback model remains, the refusal is the response you receive.

To reach the skipped model through fallback, send the full conversation in a request without `thread`. Message threads are a beta feature.